Repeating your role, tone preferences or output format at the start of each Claude Cowork session is unnecessary, because you can save that guidance once and have it apply to all sessions. The feature is called Global instructions. It is found in Settings > Cowork, where the "Edit" button beside it opens a text box and "Save" stores what you typed. Accounts on the new Claude experience, where chat and Cowork are combined, find it within Instructions for Claude, which covers every conversation.